`with_streaming_response.download` on `client.organization.plugins.versions` is how the Python SDK retrieves a plugin version's zip from the Claude Enterprise Plugins API. Used in a `with` block, it yields a response whose `stream_to_file` method writes the archive to disk. Build the file name from the plugin ID and version ID, because the name in `Content-Disposition` is derived from the plugin's name and is not unique.

```python
import anthropic

client = anthropic.Anthropic()

plugin_id = "plugin_01Hq3vX8kZcN2mB7pR4tY9wL"
version_id = "pluginver_01Km7tL4pR9xF5sU2zV3jP6q"

with client.organization.plugins.versions.with_streaming_response.download(
    version_id,
    plugin_id=plugin_id,
) as response:
    response.stream_to_file(f"{plugin_id}_{version_id}.zip")
```